**Three Ways to Stop a Zoom Meeting: A Comparison**

The partner-built Zoom plugin for Claude, kept in the anthropics/knowledge-work-plugins repository, includes a meeting-automation guide for the Zoom REST API. That guide separates three operations that sound alike: deleting a meeting, deleting one occurrence of a recurring meeting, and ending a meeting that is live. An occurrence is a single instance within a recurring series.

| Goal | HTTP method | URL | Extra input |
|---|---|---|---|
| Delete a meeting | DELETE | `https://api.zoom.us/v2/meetings/{meetingId}` | `schedule_for_reminder` query parameter |
| Delete one occurrence | DELETE | `https://api.zoom.us/v2/meetings/{meetingId}` | `occurrence_id` query parameter |
| End a live meeting | PUT | `https://api.zoom.us/v2/meetings/{meetingId}/status` | body `{ action: 'end' }` |

All three requests carry an `Authorization: Bearer {accessToken}` header.

The two deletions share a method and an endpoint. What narrows the request to a single instance is the query string `?occurrence_id={occurrenceId}`. For the whole-meeting case, the guide's function `deleteMeeting(meetingId, notifyHosts = true)` forwards its `notifyHosts` argument as the value of `schedule_for_reminder`. A caller who omits the second argument therefore sends `true`, because that is the default written into the example function.

Ending a meeting in progress differs on every count except authentication. It uses PUT rather than DELETE, it targets the `/status` path beneath the meeting, and its instruction travels in the request body:

```javascript
async function endMeeting(meetingId) {
  await axios.put(
    `https://api.zoom.us/v2/meetings/${meetingId}/status`,
    { action: 'end' },
    { headers: { 'Authorization': `Bearer ${accessToken}` }}
  );
}
```